To see how far a Claude Managed Agents workflow run has progressed, watch the events that report its stages on the session's event stream. A workflow run (beta) executes a program the agent wrote, and that program can split the job into named stages, for example "Read the contracts" followed by "Reconcile the findings." These stages are called phases, and the events that track them are phase events.